**A Rust error message with no response body in it**

Printing a failed Admin API error in Rust won't show you the response body, even though most other Claude SDKs put the full body in their error text. This matters when the API refuses a request about customer-owned storage, the Enterprise Frontier Safeguards (beta) option that keeps a workspace's Sealed Safety Data in your own bucket. Developers using Python, TypeScript, C#, Go, Java, PHP or Ruby read the text of the failed call's error and look for `error.details.error_code`. Rust developers call the API error's `error_code()` method to learn the same reason.